"Too Few Fixed Parameters" is Trap #5, the last of five ideation traps in the scientific-problem-selection skill of Anthropic's Bio-Research plugin. It says that a vague goal such as "I want to do impactful work in cell engineering" leads to paralysis. The resolution rests on the principle that "Constraints engender creativity": the scientist should fix one parameter at a time and let creativity flow. Its self-check asks whether the user has at least one concrete constraint to work with.